**Technique selection table in Anthropic's prompt engineering guide**

The technique selection table in Anthropic's "Best practices for prompt engineering for 2026" (November 10, 2025) pairs five needs with methods. A specific output format is matched with examples, prefilling (controlling the start of the response) or explicit format instructions. Step-by-step reasoning is matched with extended thinking (Claude 4.x) or chain of thought. Complex multi-stage tasks go to prompt chaining, which uses a separate prompt for each stage. Transparent reasoning goes to chain of thought with structured output. Preventing hallucinations goes to giving permission to say "I don't know."